**`managedMcpServers[].toolPolicy`: invalid values (Claude Desktop)**

`toolPolicy` on a `managedMcpServers` entry maps tool names to `allow`, `ask` or `blocked`. In Claude Desktop v2.37337.1 (2026-10-13), any other value began to block the tool that it was set for. A `toolPolicy` that was not a map of tool names blocked every tool. In both cases the MCP server entry was kept, with a configuration error, instead of being dropped.